# Code review: a Python status line program for Claude Desktop on 3P

Claude Desktop on third-party (3P) runs a status line program and shows its first printed line above the message box. This Python draft for macOS and Linux was submitted for review:

```python
#!/usr/bin/python3
import json, os, subprocess, sys

data = json.load(sys.stdin)
team = os.environ["CLAUDE_TEAM"]
note = open(data["session_id"] + ".txt").read()
used = subprocess.check_output(["budget-tool"], text=True)
print(data["model"]["display_name"], team, note, used)
```

**The `#!` line.** A script that starts with `#!` is an accepted file type if it's executable. Python, however, runs code from the user's folders unless it starts with `-I`. Claude Desktop also doesn't check the interpreter that this line names, so it must be installed where users can't change it.

**`CLAUDE_TEAM`.** The author's variable never arrives. The program gets the app's environment without `ANTHROPIC_*`, `CLAUDE_*`, `ELECTRON_*`, and `GIT_*`, and without variables that change which code is loaded, such as `PYTHONPATH` or `LD_LIBRARY_PATH`.

**The `open` call.** Values from the JSON input must not be used to build a file path. The path is also relative, and the working directory is `/`.

**`budget-tool`.** `PATH` is only `/usr/bin:/bin:/usr/sbin:/sbin`, so the in-house tool needs its full path.

**`data["model"]`.** Fields with no value are left out of the input, so `model`, like `cost`, can be missing. The program should also ignore fields it doesn't use, since later versions can add more.

Revised, with the variable and the note file dropped:

```python
#!/usr/bin/python3 -I
import json, subprocess, sys

data = json.load(sys.stdin)
name = data.get("model", {}).get("display_name", "")
used = subprocess.check_output(["/opt/example/bin/budget-tool"], text=True)
print(f"{name} {used}".strip())
```